Clients and servers that speak the Model Context Protocol (MCP) talk by exchanging JSON messages, and those messages need some channel to travel over. A developer might move them with HTTP requests, over WebSockets, or by another means, since several implementations exist. Whichever channel does the carrying, MCP's name for it is the transport.